The Dropbox plugin for Claude is an entry in the Claude plugin marketplace that links Claude to a person's Dropbox account. Once the two are connected, the user can find files, inspect them, organize them, share them, and clean up content, all from inside Claude. The plugin also lets the user save content that Claude generates into Dropbox and create sharing links. The marketplace listing describes the point of the connection as doing this work without switching tools or leaving Claude.